**Q: We have EFS access in the Claude Console, but I can't find anywhere to add our encryption key. Is a key mandatory, and did something break?**

Customer-managed keys are optional with Enterprise Frontier Safeguards (EFS), and access to them can arrive a day later than EFS access itself. To use your key or a customer's, open the Data retention page (platform.claude.com/data-controls/retention) and select **Organization**. Wait until **Encryption keys** appears there, and hold off on both registering the key and creating the workspace until it does. If a day passes and **Encryption keys** is still absent, ask your account team or contact support.